**`max_tokens=20000` in non-streaming Python requests**

`max_tokens=20000` is a practical setting for a non-streaming Claude Messages API call that aims for a very long output. The Anthropic Python SDK requires streaming once `max_tokens` goes above about 21k, and 20000 stays under that threshold. A higher limit means switching the request to streaming.

```python
client = anthropic.Anthropic()
response = client.beta.messages.create(
    model="claude-opus-5-6",
    max_tokens=20000,  # Python SDK requires streaming above ~21k
    messages=[
        {"role": "user", "content": "Large input that uses most of context window..."}
    ],
)
```